About 68% fewer benign emails were being flagged as malicious as of December 2026, and malicious recall (the share of malicious emails caught) showed no dip. Accuracy on a sealed holdout, a test set kept out of model tuning, had climbed from about 90% to 97% in the last month. Doppel, the anti-phishing company profiled in an Anthropic case study of its Claude-assisted self-healing system, reported both figures.